Devin writes a newsletter about tools for freelance designers, and he likes to try things as soon as they appear so that his reviews are timely. He has been refreshing announcements and hoping that new Claude releases reach his account early.

A subscription to the Claude Max plan addresses this. Max is Anthropic's paid plan for individual consumers who work with Claude often, and its subscribers receive priority access to the newest models, features and products. In practice, Max subscribers are among the first to experience what Anthropic releases. The benefit comes alongside Max's higher usage, which is five times the Pro plan's every five hours and every week, so Devin also has more room to test what arrives before he writes about it.